A computer science student has a free afternoon and an Anthropic API key, and wants the inventory-agent exercise from Code with Claude 2026 running on his laptop. That exercise is the StockPilot workshop in the anthropics/cwc-workshops repository, and its setup is five lines:

```bash
git clone https://github.com/anthropics/cwc-workshops && cd cwc-workshops/agent-decomposition
uv sync
cp .env.example .env
uv run seed
uv run evals --agent before
```

After copying `.env.example` to `.env`, he opens the new file and adds his `ANTHROPIC_API_KEY`. The `uv run seed` command generates the simulated inventory data, which covers 250 SKUs, so he needs no real stock records. The last line produces the full baseline by running the evals against the original agent. It runs locally, needs no deploy and takes about 9 minutes, so he can start it and keep reading the workshop instructions in the meantime.